**My capture folder mixes staging and production runs, and I'm unsure which Claude model produced what. Does that matter for a preserved-thinking replay?**

It matters a lot. On a model with preserved thinking (Claude Fable 5.2 and 5.1, Claude Mythos 5.2 and 5.1, Opus 5.5+, Sonnet 5.5+, Claude Haiku 5.5), a thinking block's `signature` records the conversation that produced it. Blocks from a model without the feature hold no such record, so the Claude API has nothing to verify and a replay of them can never show a prefix break, however much your harness rewrites history. Capture the slice on the model you are targeting. `drop_block_probe.py` prints the capture's model ids, so check them before trusting a result.